**Comparison: folders, attachments and images in the MindMeister MCP server**

The MindMeister MCP server is the connection between a user's MindMeister mind map workspace and their AI assistant, and the assistant can act on that workspace only after authorization. Besides its tools for maps, the server has three separate tool families for folders, attachments and images. They differ in which actions they name.

| Action | Folders | Attachments | Images |
|---|---|---|---|
| Add | `mm_folders_create` | `mm_attachments_upload` | `mm_images_upload` |
| List | `mm_folders_list` | `mm_attachments_list` | `mm_images_list` |
| Delete | `mm_folders_delete` | `mm_attachments_delete` | `mm_images_delete` |
| Other | `mm_folders_move`, `mm_folders_rename` | none | `mm_images_update` |

All three families have a way to add an item, a way to list items and a way to delete one. The verb for adding varies: folders are created, whereas attachments and images are uploaded.

Folders form the largest of the three families, with five tools. They are the only one of the three with a move tool and a rename tool.

Images come next with four tools. What sets them apart from attachments is `mm_images_update`, which has no counterpart in the attachment family.

Attachments have the smallest set, three tools that cover uploading, listing and deleting. An authorized assistant working in a MindMeister workspace therefore has twelve tools in total across folders, attachments and images.